**What was slowing down product launches at Lotte Homeshopping?**

Two things, according to Anthropic's "The Enterprise AI Transformation Guide for Retail." Lotte Homeshopping is a major Korean home shopping operator, and home shopping requires rigorous quality assurance (QA) across thousands of products from diverse partner suppliers. Communication bottlenecks between QA teams and product partners delayed launch timelines. Verification was also time-consuming: test reports, documentation and regulatory compliance requirements all had to be checked, including KC certification for the Korean market. The guide says this verification work created friction that slowed time-to-market.